After a reconnect, a C# client may see a custom tool call that a Claude Managed Agents session (beta) is waiting on and find the same ID among the calls it recorded before starting them. That match means the client has dealt with the call before, so running the tool a second time is ruled out. Two replies are allowed: the saved output sent once more, or an error telling the agent that the outcome is unknown. Either one travels as a `BetaManagedAgentsUserCustomToolResultEventParams` with `CustomToolUseID` set to the call's ID, and the error reply sets `IsError = true`.